Where should a pipeline look up "the version we last approved"? A developer at an architecture studio reads it back from the plugin's `served_version_id` field, and on runs where a content scan blocks the new build, her job simply exits.

Both habits need to change with the Plugins API for Claude Enterprise organizations. The `served_version_id` field might name a version that was saved in claude.ai, so the pipeline should store each version ID it sets and use that record instead.

The job should also send the request on runs that promote nothing, naming the version it wants served even if that version is already served:

```
POST /v1/organizations/plugins/{plugin_id}

{"served_version_id": "<the ID from your own record>"}
```

Each successful request sets the pin through the API again and cancels any wait. The pin is what keeps members on one version while new uploads are stored without being served. The key needs `write:plugins`.